**Q: What's the airplane comparison that Dynasty uses for its work with Anthropic?**

A: Dynasty's line, quoted on Anthropic's Claude for Financial Advisors page, is "Anthropic is the engine, Dynasty is the plane, and the advisor is always the pilot." Extending the image, Dynasty says that it builds the plane so advisors can fly it at scale and safely, without ever touching the machinery underneath. The result it claims is time returned to advisors. As Dynasty puts it, "we are not giving advisors another dashboard, we are giving them their time back!"